**Two questions to ask before resending a declined request**

First, does the retry carry a credit token to redeem fallback credit? If so, take out the `fallbacks` field, and keep other edits within what the fields-that-must-match rules permit. Second, do you have fast mode on the Claude model that receives the retry? If not, delete the setting that asked for it. For a refused request that contained

```json
{"speed": "fast", "fallbacks": "default"}
```

a token-bearing retry on a model where you lack fast mode includes neither `fallbacks` nor `speed`.